Two neuroscience labmates have opposite troubles. One has locked in her organism, method, disease and readout, so a single failed step threatens the whole plan. The other has committed to nothing and cannot decide where to begin.

Both cases fall under the "Parameter Paradox" in the scientific-problem-selection skill, a part of the Bio-Research plugin in Anthropic's knowledge-work-plugins GitHub repository. The skill holds that fixing too many of a project's parameters causes brittleness, which is the first student's trouble. Fixing too few causes paralysis, which is the second student's trouble. The sweet spot, in the skill's words, is "Fix ONE meaningful constraint". Skill 4, Parameter Strategy, is the component for deciding what to fix and what to keep flexible. In troubleshooting, its guidance is to fix one parameter at a time and let others float.